A bid writer finds ratings such as "high formality" too abstract and asks for something closer to instructions, including how to begin. The guideline template of the Brand Voice plugin, a Tribe AI plugin for Claude Cowork, follows its tone matrix with Context-Specific Guidelines for four contexts: Cold Outreach, Discovery Calls, Proposals & RFPs, and Social Media. All four use the same structure, shown here for the first:

```
#### Cold Outreach
- **Overall tone**: [description]
- **Opening approach**: [what works]
- **Do's**: [list]
- **Don'ts**: [list]
- **Example**: "[sample opening line]"
```

The Proposals & RFPs entry therefore gives her a description of the overall tone, an opening approach that works, lists of do's and don'ts, and a sample opening line to compare with her own draft.